**How to review a 3-statement model with the audit-xls checks**

A 3-statement model links an income statement (IS), a balance sheet (BS) and a cash flow statement (CF). The audit-xls skill, part of the earnings-reviewer plugin in Anthropic's anthropics/financial-services repository, gives Claude these checks, among others, for such a workbook when the audit scope is "model", meaning the whole workbook.

1. **Review the structure.** Confirm that inputs are clearly separated from calculations. Check that a color convention is applied consistently, either blue=input, black=formula, green=link or whatever the model uses. Tabs should flow logically (Assumptions → IS → BS → CF → Valuation), and date headers and units (thousands vs millions vs actuals) should be consistent.

2. **Test the balance sheet.** Total Assets must equal Total Liabilities + Equity in every period. Retained earnings (RE) must roll forward as Prior RE + Net Income − Dividends = Current RE. In an M&A model, goodwill and intangibles should flow from the acquisition assumptions. If the BS doesn't balance, quantify the gap per period and trace where it breaks; the skill says nothing else matters until this is fixed.

3. **Tie out cash flow.** CF ending cash should equal BS cash in every period. Operating, investing and financing flows should sum to the change in cash (CFO + CFI + CFF = Δ Cash). Depreciation and amortization on the CF should equal the IS figure, capital expenditure should match the property, plant and equipment (PP&E) rollforward on the BS, and working capital signs should match BS movements in receivables, payables and inventory.

4. **Search for bugs typical of this model type.** The skill names four: working capital changes with the wrong sign, depreciation that doesn't match the PP&E schedule, a debt maturity schedule that doesn't match principal payments, and dividends above net income without explanation.